Enterprises tend to default to the cloud they already use, and the large cloud providers known as hyperscalers are putting real funding into making agent workloads easy to spin up. Justin Spratt of Quantium, the Australian AI and data analytics firm, cited these two points to Anthropic as the pragmatic part of an infrastructure decision. Quantium had shifted to building its agents natively on platforms like Amazon Bedrock and Google Agent Platform, where it reaches a model garden and deploys Claude models from there.